A support operations lead asked her developer to generate a client from Zoom's published API description and use it to work with the company's call center and phone system. The developer reports that no such methods appeared in the generated code.

The OpenAPI reference in the partner-built Zoom plugin for Claude (GitHub repository anthropics/knowledge-work-plugins) explains the gap. Zoom's official OpenAPI specs do not cover the Phone API or the Contact Center API. Also missing are the Team Chat, Mail, Calendar, Rooms, Clips, Whiteboard and AI Companion APIs, along with 20+ other modern APIs. The specs are deprecated, and the v2 file was last updated in November 2018. A generator can only produce what the spec describes, so these methods will be absent. The reference says Zoom recommends Zoom Rivet, its official client library, which it lists as covering the full API.